**Do I have to switch on strict mode myself for tools generated from Java classes in Claude's tool runner?**

No. When the Java SDK generates a tool definition for the beta tool runner, it marks it `"strict": true`, which enables strict tool use. For a `CalculateSum` input class with two annotated public `double` fields, `a` and `b`, the output is:

```json
{
  "name": "calculate_sum",
  "description": "Add two numbers together",
  "input_schema": {
    "type": "object",
    "properties": {
      "a": { "description": "First number", "type": "number" },
      "b": { "description": "Second number", "type": "number" }
    },
    "required": ["a", "b"],
    "additionalProperties": false
  },
  "strict": true
}
```

Three other details show up there without any extra code: both `double` fields map to type `number`, both appear in `required`, and `additionalProperties` is set to `false`.